**`HUMAN_PROMPT` and `AI_PROMPT`**

`anthropic.HUMAN_PROMPT` and `anthropic.AI_PROMPT` were prompt constants in the `0.x` Anthropic Python SDK that belonged to the legacy Text Completions API (`client.completions.create()`, the `/v1/complete` endpoint). Version 1 of the SDK removed that API and both constants with it. No other constant takes their place. Code that still relies on them should be rewritten to call the Messages API:

```python
client.messages.create(...)
```